"Not recorded" is the wording that the Claude for Manufacturing live-dashboard rules prescribe for a close request that cannot be stored. If a user asks to close an NCR (nonconformance report) and the Quality Register dashboard is unavailable in that run, the skill is told to say that the close was not recorded and that the register was not updated. It must never report the NCR as closed in that situation.